A developer at a consulting firm is building a setup form where each client says where its encryption key is stored. Some clients use Amazon, some use Google and some use Microsoft, and he needs to know which choices the dropdown may offer.

All three work with the Claude API's Create External Key endpoint, `POST /v1/organizations/external_keys`, which registers a key that Workspaces can use to encrypt their data. The required `provider_config` parameter carries the KMS provider identity and auth coordinates, and its `type` field picks the provider:

- `"aws"` for AWS KMS, with `kms_arn`
- `"gcp"` for Google Cloud KMS, with `key_name`
- `"azure"` for Azure Key Vault, with `key_name`, `tenant_id` and `vault_uri`

The dropdown therefore has exactly three entries, and each one shows its own fields. Since these keys belong to clients, each request should also set `user_profile_id` to that client's user profile.